A release engineer plans a shell script that has Claude draft changelogs for a mobile app. The company reaches Claude through Google's Agent Platform, and she is looking for a setting that would aim the `ant` command-line tool at it.

The search can stop, because Claude Models on Google Cloud (Google managed) is unsupported by the `ant` CLI. Two other routes are available for this offering: cURL and the Anthropic SDK.

To stay in the shell, she can use cURL against the Agent Platform endpoint URL ending in `:rawPredict`, with a token from `gcloud auth print-access-token` after running `gcloud auth login` or `gcloud init`. If a small program suits the pipeline better, she can install the Python SDK and use its `AnthropicVertex` client:

```bash
pip install -U "anthropic[vertex]"
```